**Q: Procurement wants every Claude vendor relationship sorted into categories. Isn't "Claude on AWS" just another name for Bedrock, so one category?**

No, AWS has two separate offerings, and they sit in different billing groups. Amazon Bedrock is partner-operated, which means the cloud provider invoices you. Claude Platform on AWS is operated by Anthropic and billed through a marketplace.

Google Cloud splits the same way, so check the label in parentheses. The full sorting looks like this:

- **Partner-operated, invoiced by the cloud provider:** Amazon Bedrock and Claude Models on Google Cloud (Google managed).
- **Anthropic-operated, billed through a marketplace:** Claude Platform on AWS, Claude Models on Google Cloud (Anthropic managed), and Claude in Microsoft Foundry.

Record the exact product name for each account, because the cloud's name alone doesn't identify the billing model.